Carlyle said it has adopted Claude as a key part of its AI technology stack. The firm gave three reasons: Claude's strong coding capabilities, its agentic reasoning, and continual advances in both the underlying models and key features. Carlyle also called Claude "a core tool for delivering value across our firm from investing to operations to portfolio management."